**Q: Someone on my team starts some Claude Code messages with an ampersand. What is that for?**

That prefix hands work off to the web. Claude Code 2.0.45 (November 18, 2025) made it possible to send a background task to Claude Code on the web by starting a message with `&`. The ampersand belongs at the very beginning of the message, followed by the request itself. A message of that kind looks like this:

```
& update the README to describe the new build steps
```

The shortcut arrived with version 2.0.45, so run `claude --version` first if your installation might be older than that.